Does file editing by Claude depend on the cloud provider? A developer on Google Cloud gets it with Anthropic managed and Google managed Claude Models alike. On the Amazon side, it is offered through Amazon Bedrock, including bedrock-runtime, and through Claude Platform on AWS. Microsoft Foundry and the Claude API itself provide it too. On all of these platforms the feature, called the text editor tool, is stable.